Lucia is the architect of a planning assistant for construction firms. It talks to Model Context Protocol (MCP) servers, and she wants to write the "collect the answer later" logic once, in a form that survives as the protocol grows.

That goal matches the reasoning of MCP proposal SEP-1686 (created 2025-10-20). It generalized from tool-only async calls to a task primitive that augments any request, so deferred result retrieval follows a single consistent pattern across all MCP request types. On servers that support tasks, the client sends its request as a task and later uses the task ID to query state and results. The proposal called this foundation extensible to future protocol messages and features, naming subtasks as an example.

SEP-1686 is a Final historical record of the experimental `2025-11-25` feature, so Lucia should build against the current specification.